The Models API field `capabilities.server_tools.code_execution.supported` tells an application whether a particular Claude model will accept the code execution tool, the sandbox in which Claude runs Bash commands and works on files. Reading it first settles the question before any request goes out. A shorter field with nearly the same name, the top-level `capabilities.code_execution`, is not a substitute. That field describes a different ability: whether sandboxed code can call the request's other tools.